**Claude returned a request to run my function and then stopped. How does the function's output get back to it?**

You send it yourself, in a second request. Custom tools in the Claude Messages API follow a round trip:

1. Define the tool in the request's top-level `tools` parameter.
2. Read the `tool_use` blocks in Claude's response. Each gives an `id`, the tool's `name` and its `input`.
3. Send the results as `tool_result` blocks in the next request.

A definition for step 1 looks like this:

```json
{
  "name": "get_weather",
  "description": "Get the current weather in a given location",
  "input_schema": {
    "type": "object",
    "properties": {"location": {"type": "string"}},
    "required": ["location"]
  }
}
```

Custom tools work this way through the Messages API on every Claude model. Managed Agents uses events instead.